If you don't want a paused action to run when Claude Code tells you the session isn't eligible for uncharged auto mode classifier requests, press **Esc** or **Ctrl+C**. Either key drops the action and ends the turn. The session remains in auto mode afterward, and you will see the same notice ahead of the next checked action. Leaving auto mode is a separate step: once the notice has been answered, `Shift+Tab` switches the permission mode.